A language school's worksheet finder should let Claude look through folders with a few read-style commands. The Claude API's bash tool (`bash_20250124`) leaves validation to the application, and this Python function is a starting point:

```python
import shlex

ALLOWED_COMMANDS = {"ls", "cat", "echo", "pwd", "grep", "find", "wc", "head", "tail"}
SHELL_OPERATORS = {"&&", "||", "|", ";", "&", ">", "<", ">>"}


def validate_command(command):
    try:
        tokens = shlex.split(command)
    except ValueError:
        return False, "Could not parse command"

    if not tokens:
        return False, "Empty command"

    executable = tokens[0]
    if executable not in ALLOWED_COMMANDS:
        return False, f"Command '{executable}' is not in the allowlist"

    for token in tokens[1:]:
        if token in SHELL_OPERATORS or token.startswith(("$", "`")):
            return False, f"Shell operator '{token}' is not allowed"

    return True, None
```

Unparseable and empty commands fail first. The opening token must be allowlisted, and later tokens can't be operators or begin with `$` or a backtick. None of this is an enforcement boundary: `cat data.txt|grep x` gets through, since `data.txt|grep` remains a single token. Isolation in a container or virtual machine supplies the real control.